The `effort` key in the Field monitor agent definition for Claude Managed Agents is a child of `model`, not a top-level key of the `agent.md` frontmatter. It is indented to the same level as `id`, so the model identifier `claude-opus-5-6` and the effort level `low` are siblings in one object:

```yaml
model:
  id: claude-opus-5-6
  effort: low
```